Consider two products on the Claude API: one answers a lone request and stops, and the other works as an agent over many steps. Testing the first only through long sessions would fail to capture its single-turn effects, and testing the second with one-shot prompts would fail to capture what emerges only in agentic or long multi-turn work. Each eval should mirror how its product is really used. Claude Platform's eval health checklist calls this property the interaction shape.